Under `/v1/organizations/invites`, the Admin API gives a Claude Enterprise organization four operations, each called with an Enterprise Admin API key:

| Operation | Request | Scope |
| --- | --- | --- |
| Create | `POST /v1/organizations/invites` | `write:members` |
| List | `GET /v1/organizations/invites` | `read:members` |
| Get one | `GET /v1/organizations/invites/{invite_id}` | `read:members` |
| Withdraw | `DELETE /v1/organizations/invites/{invite_id}` | `write:members` |

Creation needs `write:rbac_groups` as well when `role` is `managed` or `rbac_group_ids` is non-empty. A key with the read-only `read:org_audit` scope can also make the two `GET` calls.